**Q: If our documents are incomplete, does Claude for Manufacturing's `supplier-quote-request` skill just tell me something like "spec missing"?**

No, it requires more detail than that. Step 7 of this skill in Anthropic's plugin lists every element of a complete supplier quote package that could not be located. Each item states what it is, why it matters, and where it should have come from.

The skill calls this list its most-used output and says that it has to be specific enough to act on without further investigation. Its example of an acceptable entry is "no material specification found; the drawing title block references SPEC-QS-114 which is not in the library," which it contrasts with "material spec missing."